A correct `mail` block for self-hosted Claude Managed Agents shows a username but no password, even when the SMTP server requires sign-in:

```yaml
mail:
  host: smtp.example.com
  from: cma-server@example.com
  recipients:
    - alerts@example.com
  username: mailer
```

Nothing is missing from this block, because the SMTP password doesn't belong in the settings file. It reaches the server only through the environment, where the `mail.password` setting is supplied as `CMA_MAIL__PASSWORD`.